### What counts as a failed `policyHelper` run

A run of `policyHelper`, the executable Claude Code uses to compute managed settings, fails in any of these cases:

- `path` breaks the path rules for `policyHelper.path`.
- No regular file is at `path`. The check shares the `timeoutMs` budget, so an unresponsive network mount can fail the run.
- The helper exits non-zero, is still running when `timeoutMs` elapses, or doesn't start, for example because it isn't executable.
- It writes more than 1 MiB to stdout or to stderr.
- stdout isn't a single JSON object, or `managedSettings` has a schema violation Claude Code can't repair.